An online course platform has an agent that checks lesson content. The company attached an organization-wide package of instructions named `style-guide` to the agent, and the math team's repository holds its own `.claude/skills/style-guide/`. The developer plans a renaming script, fearing one will overwrite the other.

Claude Managed Agents keeps both. Skills attached through the agent's `skills` array coexist with repository skills, which are discovered at session start in the root `.claude/skills` directory of a repository mounted with the `github_repository` resource in a cloud sandbox. If a repository skill shares a name with an attached skill, both are available, and each is announced to the agent with its own path.

The same rule covers two mounted repositories. Should the science team's repository also ship a `style-guide` skill, it is available alongside the others under its own path.